An invoice reconciliation job has two error paths: one for plain calls, and a stub marked "errors from the backup model go here, format unknown." The developer wants to know what to write in the stub.

For server errors, nothing special is needed. Server-side fallback on the Claude API (beta header `server-side-fallback-2026-07-01`) retries a refused request on a fallback model. Once that model's attempt has started, a server error from it is returned just as it would be on a direct request, so the job's existing server error handling covers it.

One case behaves differently. If the fallback model is rate limited or overloaded, its 429 or 529 error isn't returned. The job receives the previous model's refusal, with `stop_details.recommended_model` naming the fallback model. That check belongs in the refusal handling, and the stub can be deleted.